The hiring-screener skill in Anthropic's Small Business plugin sets three checkpoints for a new hire's first 30 days and has them put on the calendar before day one. The end-of-week-1 checkpoint asks whether the hire has what they need and what is unclear, while problems are still cheap to fix. Day 14 looks at how the work is going from both sides, with the first real feedback in both directions. Day 30 is an honest read on fit.